The Account Intelligence Graph is the part of Onfire, an AI revenue-intelligence platform with a connector on the Claude marketplace, that combines two kinds of data. According to Onfire's listing, it blends a customer's first-party data, given as CRM records and trial signups, with Onfire's proprietary external data. AI then refines the blend to surface accounts that fit the ideal customer profile (ICP) and high-intent buyers.